**Q: Fastest way to sanity-check a Zoom webhook receiver?**

Run the three quick probes from the webhooks preflight runbook in the Zoom plugin, which is in Anthropic's knowledge-work-plugins repository. Start with a local test payload to confirm that your signature verification path works. Next, check that a Zoom test event reaches the endpoint and gets logged. Finally, read through the logs and confirm that they contain no repeated non-200 responses. These probes are step 6 of the runbook, coming after the checks on reachability, signatures, URL validation, event subscriptions and processing pattern, and they are meant to be run before any deep debugging.